**Finance wants cuts this sprint. Any reason not to cap budgets and downgrade the Claude model on day one?**

Yes, the order matters. Budgets, effort, model choice and multi-model architectures are tradeoffs: they buy savings with intelligence, and each one changes what the model can do. If you overshoot on any of them, you give up quality. The free wins on the Claude API never put quality at stake. These are prompt caching, input-token hygiene, loop hygiene, output-token hygiene and batch processing, and they lower the bill while output quality stays where it was. Apply those first, see what gap remains, and only then consider a tighter budget, different effort, another model or a multi-model design.